**Q: If I run "Move everything" from standalone Claude Design, who ends up seeing all those design systems? Some are half-finished and I'd like to look them over first.**

Outside the HIPAA-ready configuration, it depends on the Organization-wide sharing setting in Organization settings > Artifacts (Team and Enterprise plans) at the time the move runs. If it's off, work arrives in Claude shared only with its owner and the people added by name. If it's on, a published design system that isn't private can arrive shared with everyone in the organization.

To review them beforehand, open the Design systems tab in standalone Claude Design, switch to list view, and check the Published column. Do the review before moving, since the move can't be undone.